**`allowed_callers` on computer, memory and text editor tools**

`allowed_callers` is an optional array on the tool definitions `computer_20241022`, `computer_20250124`, `memory_20250818` and `text_editor_20241022` in the Claude API beta Messages endpoint (POST `/v1/messages`). Its elements come from four strings: `"direct"`, `"code_execution_20250825"`, `"code_execution_20260120"` and `"code_execution_20260521"`. The three dated values match version strings of the code execution tool.

```json
{
  "type": "memory_20250818",
  "name": "memory",
  "allowed_callers": ["direct"]
}
```